**My Python script grabs the first item of `content` and now and then dies with an index error. Why would Claude send back an empty list?**

A likely reason is a refusal. When the Claude API declines a request before producing any output, the response is still a 200, no error is raised, and the `content` array is empty. Indexing into it then fails in your code.

Reorder the logic so that `stop_reason` is examined first:

```python
if response.stop_reason == "refusal":
    print("Claude declined this request.")
else:
    first = response.content[0]
```

The empty array is specific to refusals that arrive before any output. That is why the test belongs on `stop_reason` being `refusal`, and why it should run before you read `content`.